No sender address is preset for email on a self-hosted Claude Managed Agents server, and email setup isn't complete until one is given. Only a bare address qualifies. `agents@example.com` is in the right form, while `Risk Detection <agents@example.com>` adds a display name, which the setting can't include. The place for this required address is `mail.from` in the settings file, and its environment variable is `CMA_MAIL__FROM`.